**Using the advisor tool when Claude Code fetches no feature flags**

Sessions that skip fetching feature flags from Anthropic normally lose the Claude Code advisor tool. Whether it can be kept depends on the platform. Claude Models on Google Cloud (Anthropic managed) and Claude Platform on AWS retain it, as long as Claude Code is v2.1.300 or later. A session on the Anthropic API retains it by setting an environment variable to `1`, namely `CLAUDE_CODE_ENABLE_DEPRECATED_ADVISOR`.